**Q: I only set one tool to "allow" on our MCP server. That's permissive, so why did the whole server vanish from Claude in Outlook?**

The value of the rule doesn't matter. The Claude for Microsoft 365 add-in can't apply tool rules, so any rule, even "allow", removes the whole server from the add-in. Where you set the rule in the Enterprise Admin Console decides who loses it. A rule in the server's "Tool policy" removes the server for all members, and a group's permission policy can't clear that rule. A rule in a group's permission policy removes the server for every member of that group, even if another of their groups selects the same server without a rule.